**Code review: a model override that loses more than intended**

The pull request below creates a Claude Managed Agents (beta) session with the Python SDK. The team's agent has an `effort` level and a US `inference_geo` pin on its model, where `inference_geo` fixes the geography that serves model requests. The author wants one session on `claude-opus-5-6`.

```python
session = client.beta.sessions.create(
    agent={
        "type": "agent_with_overrides",
        "id": agent.id,
        "model": {"id": "claude-opus-5-6"},
    },
    environment_id=environment.id,
)
```

**Comment 1: the geo pin disappears.** Override values are substituted whole and are never merged with the agent's configuration. This `model` object has no `inference_geo`, so the agent's pin is cleared for the session, which falls back to the workspace's `default_inference_geo`. To keep US inference, state it:

```python
session = client.beta.sessions.create(
    agent={
        "type": "agent_with_overrides",
        "id": agent.id,
        "model": {"id": "claude-opus-5-6", "inference_geo": "us"},
    },
    environment_id=environment.id,
)
print(f"Inference geo: {session.agent.model.inference_geo}")
```

The platform checks the value against the workspace's `allowed_inference_geos` when the session is created. The printed line shows the value that the response echoes.

**Comment 2: the effort level is lost too.** The agent's `effort` lives in the object being replaced. As written, the session uses the default effort of `claude-opus-5-6`. If the earlier level matters, add `effort` next to `id` in the override's `model` object, and choose a level that the model supports, since any other returns a 400 error.

**Comment 3: keep `id` in the model object.** Even when the only goal is to add a geo pin, the model `id` has to be repeated, for the same full-replacement reason. A `tools` override, if one is added later, must likewise enumerate all the tools the session needs.